An account manager at a digital agency has just signed a furniture retailer that has been advertising on Quora for some time under another firm. He does not want to move any money or change anything until he understands the state of what he has inherited. The Quora Ads Optimizer plugin by Automations.app, listed in the Claude marketplace, includes a skill for this moment called `quora-ads-account-review`. It audits Quora Ads accounts before three kinds of work: reallocating budget, diagnosing underperformance or onboarding a new advertiser. His case is the third, since the retailer is new to the agency. The same skill would apply later if he planned to shift spend between campaigns or needed to work out why results had fallen short.